A quiz-building tool for teachers has accumulated several model IDs in its config file over the years. Before making Claude's questions follow a fixed format, the developer needs to know which IDs qualify.

Structured outputs, including JSON outputs through `output_config.format`, make responses follow a schema. The supported Opus, Sonnet and Haiku models are:

- Opus: `claude-opus-5-6`, `claude-opus-5-5`, `claude-opus-5`, `claude-opus-4-8`, `claude-opus-4-7`, `claude-opus-4-6`, `claude-opus-4-5-20251101`
- Sonnet: `claude-sonnet-5-6`, `claude-sonnet-5-5`, `claude-sonnet-5`, `claude-sonnet-4-6`
- Haiku: `claude-haiku-5-5`, `claude-haiku-4-5-20251001`

Two of these IDs carry a date suffix and should be compared with the config exactly. Support does not make the models identical: Claude 5.5 and earlier models have their own structured outputs guidance, and the stop reason that can flag a rare schema mismatch applies to models later than Claude 5.5.